**Q: We use Tamarac and MoneyGuide. If they're hooked up to Claude, does that mean an advisor can get a full understanding of a household's whole plan just by asking?**

A: The claim is narrower than that. A partner quoted on Anthropic's Claude for Financial Advisors page says that bringing Claude together with Tamarac and MoneyGuide means an advisor can understand "certain elements of a household or a financial plan in the time it takes to ask." The statement covers certain elements rather than everything. The partner's reasoning is about time: "Every hour an advisor spends assembling information is an hour not spent with a client."